Two kinds of traffic flow from an async tools client to its agent: things the user says, and results from custom tools that the client ran. Claude Managed Agents (beta) routes both through one Python method, `client.beta.sessions.events.send`. The event's `type` tells them apart, `user.message` or `user.custom_tool_result`, and in either case `content` is a list of blocks shaped like `{"type": "text", "text": text}`. A tool result looks like this:

```python
from anthropic import Anthropic

client = Anthropic()
session_id = "sesn_..."


def send_result(call_id: str, text: str) -> None:
    client.beta.sessions.events.send(
        session_id,
        events=[
            {
                "type": "user.custom_tool_result",
                "custom_tool_use_id": call_id,
                "content": [{"type": "text", "text": text}],
                "is_error": False,
            },
        ],
    )
```